Starting a new trivia-night app, a Python developer sketches how it will follow the agent that writes quiz rounds: a `while` loop, a `requests` call, a retry counter and some timeout values. A reviewer asks whether any of that needs writing.

It mostly does not. For receiving Claude Managed Agents events, the Python SDK is preferred over a raw HTTP poll loop, because its methods handle timeout and retry sanely. Two methods cover the need:

- `client.beta.sessions.events.stream()` receives events in real time.
- `client.beta.sessions.events.list()` reads the paginated event list.

The hand-written version has a trap. Timeouts in `requests` and `httpx` are per-chunk read timeouts, so a response that keeps trickling bytes can block forever unless the developer adds a wall-clock deadline, such as a watchdog thread.